**Task budgets and time limits**

A task budget on the Claude API is a token allowance shared across an agent loop's requests, which the model paces itself to. Since it counts tokens, it limits seconds only indirectly. When the real limit is in seconds, a clock is the better fit: the elapsed time against the limit, added to the end of the newest user message before each request so the model can see it.